**`tests/test_role_registries.py` and the prompt-byte boundary**

`tests/test_role_registries.py` in Anthropic's commerce-agents repository asserts, for each item, which parts of an agent's setup are prompt bytes (content that renders into the cached static system text or tool list) and which are not. Skills, presentation extensions and delegates are prompt bytes. Guardrail limits, memory settings and cart caps are not, and neither are the three latency knobs:

```
eager_tool_dispatch
rolling_conversation_cache
eager_partial_frames
```